To find which calls in an application fall under the Claude Managed Agents (beta) data handling terms, check the request paths. The terms say that the feature lacks HIPAA eligibility across all sub-features, and that it lacks zero data retention (ZDR) eligibility apart from self-hosted Managed Agents under Legacy ZDR. Three endpoints are named as applicable: `/v1/environments`, `/v1/sessions` and `/v1/agents`.